Data categories that a company collects without stating them in its privacy policy can come to light in responses to data subject access requests (DSARs). Each response is therefore checked for categories absent from earlier DSAR responses and for additions to the systems list, and a collected category missing from the policy gets flagged. The check is one step in the sweep mode of the policy-monitor skill, which Anthropic's claude-for-legal repository includes in its privacy-legal plugin.